**Q: I'm a new IP paralegal. We just got a registration and also paid a fee on an older patent. Which options in the ip-legal portfolio skill handle those?**

Use `/ip-legal:portfolio --add` for the new registration. It takes you interactively through the asset's type, jurisdiction, number, dates, owner and business owner, and it captures a custom rule if the jurisdiction isn't one of the built-in ones.

The fee payment goes through `/ip-legal:portfolio --update`, which records a maintenance filing or fee payment, syncs with your IP management system, or changes an asset's status. Before any deadline is set to `filed`, the skill tells Claude to enforce the consequential-action gate. In the ip-legal plugin of claude-for-legal, that means consequential actions such as filing need explicit confirmation.